The Claude Tag API never returns a credential's secret, from any endpoint. Credentials for outside services are one part of a Bundle, the named set of access that gets attached to Slack channels or workspaces for Claude. The API can change a Bundle's credentials, but it offers no way to read their secrets back, even with the `read:claude_tag` scope. The API is a beta for Claude Enterprise organizations only.